**where do i click to set my own monthly budget on claude platform on aws?**

Sign in to the Claude Console with the Admin role, which setting limits requires, and open `platform.claude.com/spending/spend-limits`. A limit needs at least one email recipient, so add that first. Then choose the scope:

- **Whole organization:** under **Organization limit**, click **Set limit** or **Adjust limit** next to **Monthly spend limit**.
- **One workspace:** under **Workspace limits**, pick the workspace from the dropdown menu, then click **Set limit** or **Adjust limit** next to **Monthly spend limit**.

Amounts are in US dollars at list prices, and they sit below the monthly spend cap that comes with your organization's usage tier.